**To keep requests lean, I build `tools` dynamically and include the wait tool only while a job is active. Good idea?**

No, for two reasons. First, a Claude API request must have the wait tool entry whenever its `messages` contain a running result (a `tool_result` with `"status": "running"`) or a late result (a later `tool_result` for that same call). The rule still applies after every async call has ended.

Second, adding the entry partway through changes `tools`, which affects prompt caching and preserved thinking.

Declare it on the conversation's first request, then keep it on every later request that sends `tools`:

```json
{ "type": "wait_20261101", "name": "wait", "max_wait_seconds": 600 }
```